**How do I disable the `web-fetch` subagent in Claude Code and verify it worked?**

Put this deny rule in a settings file. Managed settings will apply it to your entire organization.

```json
{
  "permissions": {
    "deny": ["Agent(web-fetch)"]
  }
}
```

Then open a new session, have Claude fetch a page, and make sure the subagent's signs are absent. In the terminal, for instance, a permission prompt titled `Fetch · from the web-fetch agent` should no longer show up.

One exception applies. In an organization that sets `allowManagedPermissionRulesOnly`, Claude Code disregards this rule in your own settings files, so ask your administrator to add it to managed settings.